The `Response:` clause in Claude Code's `API returned an empty or malformed response` error describes what came back: content type, kind of body (such as `body is an HTML page` or `empty body`), size in bytes, and whether an Anthropic request id was present. It also lists a recognizable server like `nginx` or `cloudflare` and intermediary headers like `cf-ray` or `via` when present. A further sentence gives the failed streaming request's id and the failure that triggered the retry, plus, if a stream had opened, how many events arrived and, if any did, how long it had been silent. Before v2.1.234, the message stopped after `intercepting the request`.